The Messages API, with adaptive thinking, carried every setting in Anthropic's November 3, 2026 evaluation on DeepResearch Bench II, a rubric-graded benchmark for research agents. A setting paired a model with an effort level, and there were eight: Claude Sonnet 5.5 at `high`, Claude Opus 5.5 at `medium`, and `low`, `medium`, and `high` for both Claude Fable 5.1 and Claude Fable 5.2. Each got 3 runs with a single attempt per task. Production safety classifiers were on for the three released models; Fable 5.2 had not yet been released.